**I assumed claude-tag-troubleshoot was MIT-licensed like a lot of small plugins. Is that correct?**

No, the license is Apache 2.0. The README for claude-tag-troubleshoot, the Claude Code plugin in Anthropic's GitHub repository anthropics/claude-tag-plugins that helps set up and debug the @Claude agent, states "Apache 2.0" under its License heading. That is the license given for the plugin, which consists of the `config-guide` and `debug-plugins` skills and the `/claude-tag-troubleshoot:debug-plugins` command.